`openshell-prover check`, the NVIDIA OpenShell command that tests a policy against a boundary policy it must not exceed, has three outcomes. A policy that stays inside produces `result: within_boundary` and exit code 0. One that goes beyond produces `result: exceeds_boundary`, exit code 1 and a counterexample, meaning a request the policy allows and the boundary does not. Exit code 3 means it cannot decide. For that reason the README of the OpenShell demo in anthropics/claude-quickstarts says to treat anything but 0 as drift.

```sh
openshell-prover check sandbox.yaml --boundary boundary.yaml
```